**Q: Our product runs overnight jobs on Claude for each client. With Linked billing, does somebody at the client need to be awake to authorize those calls?**

No one has to approve individual requests. In Linked billing, a beta feature of Claude Platform OAuth, the customer approves your app a single time. That approval creates a connection, the tie between their Claude organization and your app, and it stays in place until the customer ends it or you do. After your back end has exchanged the one-time code from the approval for the connection's ID and OAuth tokens, Anthropic can bill the customer's organization for requests your back end makes on their behalf. Your overnight jobs fall under that same connection while it lasts.